**Q: I ran `agentpolicy stop --all`, then `agentpolicy resume --session` for one session, and it's still blocked. Also, will it pick up where it left off?**

`resume` lifts only the stop with the same scope, so in the claude-quickstarts openshell-policy reference a session-level resume leaves the session covered by `--all`. As for continuity, a sandbox that a stop locked down is replaced rather than reused when its session next runs. The new one begins from the profile's current starting policy, so the rules that session was granted and everything in its `/workspace` are gone. While a stop stands, promote, which turns used access into a `policy.yaml` diff, leaves the covered sessions' grants out.